**Q: What happens if I ask the ip-legal clearance skill about a country that isn't the US, the EU or the UK?**

The `/ip-legal:clearance` skill in Anthropic's claude-for-legal repository sets out likelihood-of-confusion frameworks only for those three, and for any other jurisdiction it tells Claude never to apply US doctrine silently. Claude is given this statement to use: "I don't have [jurisdiction]'s confusion framework. Applying the US test would give you a wrong answer that looks right."

Three options follow. Claude can search for the applicable standard, you can route the question to a trademark specialist in that jurisdiction, or Claude can note that the jurisdiction is out of scope.